Screen Recording and Accessibility are the two macOS permissions that the terminal needs in order to run the computer-use-best-practices quickstart from anthropics/claude-quickstarts. Screen Recording allows screenshots, and Accessibility allows mouse and keyboard control. Both are granted in System Settings → Privacy & Security, after which the terminal must be fully quit and reopened so that macOS picks up the change. The agent's preflight opens these panes on the first run, and two commands open them manually:

```bash
open "x-apple.systempreferences:com.apple.preference.security?Privacy_ScreenCapture"
open "x-apple.systempreferences:com.apple.preference.security?Privacy_Accessibility"
```